The executive director of a senior services charity has staff who are curious about Claude and a board that wants it introduced responsibly. She has been assembling her own training from scattered articles and has no way to show who finished it.

The AI fluency for nonprofits course, offered alongside Claude for nonprofits, addresses both problems. It covers three areas: responsible AI adoption, practical examples of use, and guidance on implementing AI across an organization. The first speaks to her board's concern, the second gives staff concrete starting points, and the third helps her plan the rollout.

The course also includes a shareable completion badge, so staff who finish have something to show for it. For further ideas, she can point the team to Anthropic's use case library.